Making Claude Sonnet 5.5 start answering without reasoning first takes a different Messages API value from the `disabled` used by Claude Haiku 5.5 and Claude Opus 5. The option exists only when effort is no higher than `high`. For Sonnet 5.5, `thinking.type` must be `between_tools`, as this Anthropic Python SDK request shows:

```python
import anthropic

client = anthropic.Anthropic()

response = client.messages.create(
    model="claude-sonnet-5-5",
    max_tokens=1024,
    thinking={"type": "between_tools"},
    messages=[{"role": "user", "content": "Reply with one label, bug or feature request: please add dark mode."}],
)
```